Nadia leads mobile development at a language school. Her team's help screen starts text, video and call-back support, and she asks what the app should do with all of it once the student closes that screen.

The cleanup pattern in the partner-built Zoom plugin's Android Contact Center examples (GitHub repository anthropics/knowledge-work-plugins) releases the services in `onDestroy()`:

```kotlin
override fun onDestroy() {
    ZoomCCInterface.releaseZoomCCService(chatEntryId)
    ZoomCCInterface.releaseZoomCCService(videoEntryId)
    ZoomCCInterface.releaseZoomCCService(callbackApiKey)
    super.onDestroy()
}
```

`ZoomCCInterface.releaseZoomCCService(...)` is called once for each identifier that was used at init. The chat and video services were initialized with `entryId` values, so they are released with `chatEntryId` and `videoEntryId`. The scheduled callback service was initialized with an `apiKey`, so its release takes `callbackApiKey`. The call to `super.onDestroy()` comes last, after all three releases. Nadia's team needs those same identifiers available when `onDestroy()` runs.